One Ruby codebase, a help-desk assistant, gets installed for customers on different clouds: some on Amazon, some on Google, some on Microsoft. Its vendor has begun sketching hand-written adapters for reaching Claude on each.

The Anthropic Ruby SDK already has a separate client class for each platform:

- **Claude Models on Google Cloud (Google managed):** `Anthropic::VertexClient`
- **Claude Models on Google Cloud (Anthropic managed):** `Anthropic::GoogleCloudClient`, in beta
- **Amazon Bedrock:** `Anthropic::BedrockMantleClient` for the `bedrock-mantle` endpoint, or `Anthropic::BedrockClient` for the `bedrock-runtime` path
- **Claude Platform on AWS:** `Anthropic::AWSClient`, in beta
- **Microsoft Foundry:** `Anthropic::FoundryClient`

The vendor selects the class that matches each customer's platform. Google Cloud has two offerings and Bedrock has two endpoints, so the cloud's name alone doesn't settle the choice. The Google and AWS classes also each need an extra gem.